**I'm reviewing a teammate's setup that lets our Google Cloud workloads trade identity tokens for Claude API access. What should I check to be sure the rule isn't too loose?**

Look at the `match` block of the Anthropic federation rule, the Workload Identity Federation resource that determines which Google tokens are accepted. It should be as narrow as your use case allows. Four things are worth checking:

- `claims.sub` contains the service account's full numeric unique ID, with no `subject_prefix`.
- `claims.email` pins the service account's readable address next to that ID.
- `audience` equals the exact value the workload requests from the metadata server, such as `https://api.anthropic.com`.
- On Google Kubernetes Engine with `format=full` tokens, a `condition` such as `claims.google.compute_engine.project_id == "my-project"` limits the rule to one project's nodes.